**Q: The discovery URL loads from my laptop on the office VPN. Does that prove Anthropic can verify our signatures for Claude federation?**

Not by itself, because the test has to run over public HTTPS. For a Workload Identity Federation issuer in `discovery` mode, fetch `<jwks.discovery_base or issuer_url>/.well-known/openid-configuration` over public HTTPS on port 443. Then confirm that the `jwks_uri` in it, the address of the JWKS (public key set), resolves.

The other modes have different tests. For `explicit_url`, fetch the JWKS URL directly. For `inline`, confirm that the issuer's signing key has not rotated since you registered the keys.

If a `discovery` or `explicit_url` issuer rotated its key and signed with it immediately, exchanges can fail for up to a minute while Anthropic's cache refreshes.